The `request-id` header in a Claude API response identifies that request with a globally unique value:

```http
request-id: req_018EeWyXxfu5pfWkrYcMdjWG
```

Include this value when contacting support about a specific request. On Claude Platform on AWS, responses also carry `x-amzn-requestid`, an AWS request ID that is added alongside the standard `request-id` header and does not replace it.